**The full mannered prose prompt for Claude Fable 5.1**

The full mannered prose prompt counters dense writing from Claude Fable 5.1 by defining the anti-pattern, illustrating it with paired phrases, and explaining the harm. Add it to a user message (preferred) or the system prompt.

```text
Mannered prose substitutes metaphor and flourish for direct statement. Instead of "a parameter worth varying," the mannered writer produces "a dial worth turning." Instead of "this point still matters," they write "this point earns its keep." The phrases exist to display the writer, not to convey the idea, and readers can tell. That is why mannered prose irritates: it makes the reader work harder so the writer can perform. It is also imprecise. Metaphors drag in connotations the writer did not choose and cannot control. The fix is to say what you mean. When a literal phrase is available, use it.
```